**Q: A colleague told me that Slack's product chief wrote an essay arguing that everyday work chatter is what makes AI agents useful. Did I get that right?**

Yes. The essay is "The Work is the Conversation," by Jaime DeLanghe, Chief Product Officer at Slack. Her argument, as Anthropic summarizes it in its article on how Slack builds human-agent teams, is that the conversation around the work is the context that agents need to be useful. With that context, she argues, agents can finally help achieve the decades-old goal of turning scattered knowledge into productivity. The essay extends to agents a case she had long made for people: work should happen in the open, where others can read and search it.